**Q: I'm building one parser for the Claude project events and the custom role events. Which fields do they share, and can I count on the organization ID being there?**

In the Claude Compliance API feed, `GET /v1/compliance/activities`, activities such as `claude_project_viewed`, `claude_project_file_uploaded`, `rbac_role_assigned` and `rbac_role_created` have a common core. Each includes an `actor`, which comes in several shapes, among them APIActor, UserActor and UnauthenticatedUserActor. The other shared fields are all optional: `type`, `id`, `created_at`, `organization_id` and `organization_uuid`.

You can't rely on the organization being present. Both `organization_id` and `organization_uuid` can be missing or null, so define them as optional, nullable strings in your base model and add the activity-specific fields on top.